Where an Anthropic Workspace stores its data is recorded in `workspace_geo`, whose available value is "us" and which cannot change after creation. The inference geo used when a request omits the parameter, either "global" or "us", is in `default_inference_geo`. The permitted inference geos are in `allowed_inference_geos`, a List of String in which `["unrestricted"]` stands for the API value "unrestricted" and allows all geos. All three are read-only and sit under `items.data_residency` in the `anthropic_workspaces` data source of the Anthropic Terraform provider.